**Question:** I figured the only way to check my `MCPClient` class from the Claude Academy Vertex AI course was to run the whole app and chat with Claude. Is that right?

**Answer:** You can test the client directly. `MCPClient` is the custom Python class that the course on Claude with Google Cloud's Vertex AI writes around the Model Context Protocol (MCP) Python SDK's client session. It is used as an async context manager, meaning you open it with `async with`, and it takes the server's command and arguments. The client file includes a testing harness that connects to the MCP server and runs commands against it. Have the harness list the tools and print them:

```python
async with MCPClient(
    command="uv", args=["run", "mcp_server.py"]
) as client:
    result = await client.list_tools()
    print(result)
```